**`memory_store_id` and `memory_id` in Retrieve a Memory (Amazon Bedrock)**

`memory_store_id` and `memory_id` are the two path parameters of the beta Retrieve a Memory endpoint of the Claude API on Amazon Bedrock. Both are strings. `memory_store_id` identifies the memory store that holds the memory and has the form `memstore_...`. `memory_id` identifies the memory to fetch, which is a text document inside that store, and has the form `mem_...`. They fill the placeholders in this route:

```
GET /anthropic/v1/memory_stores/{memory_store_id}/memories/{memory_id}
```